# Request-by-request trace of a coding agent across two summaries

This trace follows a Claude API agent using on-demand compaction (beta `compact-2026-09-04`), without the `inline-tools-2026-09-15` header.

**Early turns.** A `role: "system"` message says to run tests before each commit, a `tool_removal` block withdraws a deploy tool, and one message sets its own effort level.

**Compaction request.** The agent resends the messages of an earlier request, which include those turns, with `"compaction": {"type": "summarize"}` and receives block A.

**Adopting request.** Block A replaces the summarized messages. The testing instruction and the `tool_removal` now stop applying, because they sat inside the summarized range. Had block A carried a `tool_changes` field, the tool change would have been exempt. The Python harness orders the history like this:

```python
messages = (
    [{"role": "assistant", "content": [block_a]}]
    + kept_turns
    + [new_user_turn, redeclared_system_message]
)
```

`redeclared_system_message` is a `role: "system"` message restating the instruction and the `tool_removal`. It comes directly after the new `user` turn and stays in that position from now on. Inserting it between block A and `kept_turns` would break the thinking in those turns.

The effort level is gone as well. Until a later message sets one, turns use the top-level `output_config.effort`, or the model's default if the request sets none.

**Following requests.** Block A remains first each time.

**Second compaction.** The agent sends `compaction` on a request that begins with block A and receives block B. From then on only block B is sent. A request holding both A and B would return a 400.